**How to go from a docket to a finished motion with the Clio plugin for Claude**

The Clio plugin lets one line of work in Claude move from reading a case file to exporting a draft. The order below is one practical sequence.

1. **Review the filings.** Ask Claude to go through the filings in the case. The plugin's docket analysis covers US federal and state cases.
2. **Build a procedural timeline.** Have the filings arranged into a timeline of the case's procedural history.
3. **Look at the people involved.** Ask how the judge has handled similar matters, and ask the same about opposing counsel.
4. **Draft.** Turn the research into a motion. The plugin also produces memos, letters and clauses from research, so the same step can yield a memo or a letter when that is what the matter calls for.
5. **Revise in conversation.** Describe the changes to Claude and keep refining the draft in the same exchange.
6. **Check citations.** Supply a document and have the plugin verify the authorities cited in it.
7. **Export.** Save the result as a Word file or a PDF.
8. **Resume later.** When the work spans several sittings, continue the earlier conversation instead of starting over. The plugin's tools in this area include `continue_conversation`, `list_conversation_history`, `get_conversation_messages` and `get_conversation_metadata`.

Using the plugin requires Clio Work, and the features and jurisdictions on offer depend on the plan, so some of these steps may not be open to every user.